**I'm scripting a check on `AssumeRole` events for our Enterprise Frontier Safeguards S3 roles. What account ID do I compare against?**

Compare against the Anthropic AWS account that your setup file named. The setup files that the Claude Console provides for customer-owned storage on Amazon S3 name account `804820989669`, so that is the caller to expect on every `AssumeRole` call into the IAM roles that the setup created. Point the script at the AWS CloudTrail events in `us-east-2`, whatever region holds the bucket. If it finds a different account assuming those roles, contact your Anthropic account team. Keep this ID separate from `915198916910`, which belongs to calls on a customer-managed key. Enterprise Frontier Safeguards (EFS) is a beta feature of Claude Platform.